**A subagent's own fetch cap wins over the session agent's**

Suppose the session's agent caps fetched page content at 5000 tokens and a subagent's tool configuration sets 20000. The subagent's thread uses 20000, because Claude Managed Agents (beta) does not merge this setting in multiagent sessions. Had the subagent left it unset, the thread would take the calling agent's value, and failing that, the current value of the session's agent. The setting is `max_content_tokens` on `web_fetch`, and `user_location` on `web_search` follows the same fallback. Only domain lists are combined.